The `sc-click-session-reconciliation` skill belongs to Search Console Skills, a plugin made by Automations.app and listed in the Claude marketplace. Its described job is to explain the differences among three measures: authorized Search Console clicks, analytics sessions and business conversion events. This explanation is meant to come before an SEO (search engine optimization) outcome report is created.